**Q: I figured the returns-analysis skill just shows gross returns and leaves fees and carry to me. And does it care if management rolls equity?**

The first assumption is mistaken. The returns-analysis skill in Anthropic's anthropics/financial-services repository tells Claude to always show returns both gross and net of fees and carry (carried interest) where applicable. It does care about rollover as well. Management rollover and co-invest change the equity check, meaning the amount of equity invested in the private equity deal, so the skill instructs Claude to ask about them if they are relevant. Equity invested is the denominator in the skill's formula for MOIC (multiple on invested capital) and also appears in its IRR equation.